**The Microsoft 365 connector delivers text, not the file**

The Microsoft 365 connector in Claude Desktop (Claude for Government) gives Claude the text of a PDF or Office file rather than the file itself, whichever permissions an administrator selects. Claude can therefore read the file but cannot fill it in or change part of it. For that kind of edit, the member downloads the file and attaches it in Cowork, or attaches it in Chat with **Advanced file analysis** turned on.